The Compliance API's `GET /v1/compliance/apps/sessions/local` spans every linked Claude Enterprise organization that the key can read and returns session metadata with no transcript content. It lists local sessions, those run on users' machines. Organization and user filters, which the remote session list offers, are absent. Results are bounded in time through `created_at.gte`, `created_at.gt`, `created_at.lt`, and `created_at.lte`, and each value must be an RFC 3339 timestamp that includes a UTC offset.